**Q: Some of my tasks are done out loud. How does the `k12-lesson-plan-creation` skill keep them from printing on the kids' worksheet?**

It uses a faceted key in the `shared` block of `lesson.json`, meaning a value split into parts for each audience:

```
{teacher: …, student: null}
```

With `student` set to `null`, nothing prints on the student page, and that is how oral or teacher-led tasks stay off the worksheet. When the `student` facet does have content, a student page renders it first and follows it with any `stimulus` blocks, so students see the task and then what it works on. Nothing else from that key appears there, which means the teacher facet stays off the student page.